DeepIP's connector for Claude reaches past patent documents into related legal and technical material. Through it, Claude can search PTAB decisions from the USPTO, telecom standards documents, and non-patent literature. Case law is searchable too, including German federal case law, which the DeepIP listing in the Claude marketplace also refers to as German RIS.